**The life of a workspace, seen through Claude Admin API sensitive actions**

Following one workspace in a Claude Console organization from creation to archive shows where *sensitive actions* fall. These are Admin API requests able to change access, weaken protections or move data. Every one below should carry an `org:admin` access token, whose short life caps the damage of a leak. Paths come after `/v1/organizations`.

**Preparation.** `POST /external_keys` creates an external key and `POST /external_keys/{external_key_id}` changes it. External Storage is created with `POST /external_storage`, changed with `POST /external_storage/{external_storage_id}` and activated with `POST /external_storage/{external_storage_id}/activate`.

**Creation.** `POST /workspaces` is a sensitive action when it includes `external_key_id`, which sets the workspace's external key, or `inference_data_privacy`, which sets its External Storage or human review. The same fields make a later `POST /workspaces/{workspace_id}` sensitive.

**Staffing.** New people are invited with `POST /invites` and added with `POST /workspaces/{workspace_id}/members`. `POST /workspaces/{workspace_id}/members/{user_id}` changes a workspace role, while `POST /users/{user_id}` changes a member's role in the organization. Enabling an API key counts too, through `POST /api_keys/{api_key_id}/enable` or `POST /api_keys/{api_key_id}` with `"status": "active"`.

**Monitoring.** `POST /telemetry_destinations/{destination_id}/workspaces/{workspace_id}` puts the workspace on an OpenTelemetry destination. Adding the destination (`POST /telemetry_destinations`), changing or deleting it (`POST` or `DELETE /telemetry_destinations/{destination_id}`) and merely testing it (`POST /telemetry_destinations/{destination_id}/test`) are equally sensitive.

**Wind-down.** `DELETE /workspaces/{workspace_id}/members/{user_id}` removes a workspace member, and `DELETE /users/{user_id}` removes someone from the organization. `DELETE /telemetry_destinations/{destination_id}/workspaces/{workspace_id}` takes the workspace off its destination. Finally, `POST /workspaces/{workspace_id}/archive` is a sensitive action if the workspace has External Storage attached.